# Security Briefing: Credentials, Boundaries and Logs in Claude Tag

**Subject.** Claude Tag places Claude in shared team channels under an access model that Anthropic calls agent identity, in which Claude uses its own admin-provisioned accounts.

**Who is acting.** Claude does not act on behalf of a single user in a channel where Claude Tag is active. Slack posts come from the Claude app, pull requests come from the Claude GitHub App, and warehouse queries run under a service account that an admin provisioned. Anthropic's claim is that, with no personal user credentials involved, a shared channel can never serve as a side door into someone's private documents.

**How credentials are handled.** When an admin adds a connection to a channel's profile, the credential is stored independently and mapped to the identity of that channel. It is injected at the network boundary at request time. Any outbound traffic to a host that an admin has not allowed is blocked outright.

**Where the boundaries lie.** Each private channel gets a distinct identity, while a workspace's public channels share one workspace-level identity. Both access and memory follow those lines. Claude's identity in a legal channel can't reach code that wasn't granted there, and its identity in an engineering channel can't read legal documents that weren't granted there. What Claude learns in a private channel never appears in the wider workspace.

**What is recorded.** Every routine, memory write and network call made with agent credentials is recorded. A second record exists outside Claude Tag: since Claude acts under its own service accounts, the same actions land in the logs of each connected system.